**Q: I'm new to Claude Code. On long sessions it compacts the conversation, and afterwards Claude seems to have lost track of which files we were editing. Is there a way to remind it automatically?**

Yes, with a hook, which is code that Claude Code runs at a fixed moment in a session. Compaction drops a lot of detail, so set up a hook on the SessionStart event and give it the matcher `compact`. It runs right after each compaction.

Have that hook print a short summary of the files you've been working on. The printed summary goes back into context, which lets Claude pick up where it left off instead of starting cold. A simple command for this is `git status --short`, which lists your uncommitted changes. Once it's in a settings file, run `/hooks` to check that it's registered.